**Q: Every custom tool example I've seen for the Claude Agent SDK returns text. My tool produces charts and files, so is text the only thing I can give back to Claude?**

Text is one of five options. A custom tool's handler, the async function that runs when Claude calls the tool, returns a `content` array made of result blocks. Each block carries a `type`, which can be `"text"`, `"image"`, `"audio"`, `"resource"`, or `"resource_link"`. For images or files, put `image` or `resource` blocks in that array. The `content` field itself is required on every result, whichever block types you place in it.